# Questions and answers: PHI and cleanup in Claude Tag

**Does Anthropic's Business Associate Agreement (BAA) make Claude Tag HIPAA-eligible?**
No. Claude Tag, which is Claude working in Slack, is not a HIPAA-eligible service under the BAA. Do not submit protected health information (PHI) to it. If anyone in the workspace handles PHI, set Claude Tag up so that places that might include PHI are closed to its reading, searching and connections.

**Can it run in an organization that uses Anthropic's HIPAA configuration?**
Not where that configuration is applied to Claude Code and Cowork in local mode. Ask your account team about a separate Claude organization, without the configuration, to hold the Slack pairing.

**What if PHI gets posted in a channel Claude can read?**
Follow Anthropic's steps for PHI posted where Claude can read it, together with your own incident-response, HIPAA, retention and legal-hold obligations. Keep the PHI out of any email you send Anthropic as part of those steps.

**What does removing a channel's scope delete?**
`Remove this scope`, in the ⋯ menu on the channel's page if the menu lists it, deletes the channel's transcripts, memory, routines and published artifacts. Notes saved to shared workspace memory and transcripts in other channels remain.

**Which control deletes those as well?**
Disconnecting the workspace does. The Disconnect control is under Connected workspaces on the Slack page's General tab. As the largest deletion control, it removes the workspace's sessions and transcripts, memory, channel routines, published artifacts, scopes and members' account links.

**Is anything left after either one?**
Yes. Pages, tickets and pull requests that Claude Tag created in connected tools stay in those tools, and cleaning them up is your job.